A car rental company has revoked a leaked setup token on the MCP tunnel between Claude Enterprise and its fleet system. The engineer hands the Owner a list of the certificate authorities (CAs) that should exist. On the tunnel's page, the Owner spots a token that nobody remembers creating.

The Owner's task here is to compare **Certificates** with the list and check each token. A certificate or token is unknown when no cluster or host uses it and no Owner recognizes it. The Owner revokes an unknown item, with one exception: when a leftover CA case applies, a running proxy might still serve that CA, and its fingerprint was never recorded, no certificate on the tunnel is revoked.

Whether or not the item is revoked, the next step is the response for a compromised MCP tunnel. The company revokes the mystery token and moves to that response.